# Decision guide: where a Claude Code setting belongs

Claude Code has two channels for central configuration. Server-managed settings come from Anthropic's servers on Claude for Teams and Claude for Enterprise plans. Endpoint-managed settings are deployed to devices through MDM, registry policies or `managed-settings.json`. A few values need a specific home.

**Do sessions use Anthropic profiles or federation credentials?** In sessions that support them, put `ANTHROPIC_PROFILE`, `ANTHROPIC_CONFIG_DIR` or the Workload Identity Federation variables in the shell or service that starts Claude Code. Neither managed `env` block is suitable. When Claude Code connects directly to `api.anthropic.com`, its check for these credentials runs before the server-managed or endpoint-managed block applies, so values placed there can be missed.

**Is authentication through federation, and is policy still required?** Choose endpoint-managed settings, because the server-managed settings fetch doesn't use federation.

**Does the settings fetch have to cross a proxy?** Define `HTTPS_PROXY` in the shell environment, in user settings, or in an endpoint-managed `env` block through MDM or `managed-settings.json`. The endpoint-managed route needs Claude Code v2.1.223 or later. An existing `ALL_PROXY` that names the proxy doesn't change this instruction: set `HTTPS_PROXY` too.

**Must clients refuse to start without fresh policy?** Use `forceRemoteSettingsRefresh`, which makes a session that fetches server-managed settings wait for the fetch and exit if it fails:

```json
{
  "forceRemoteSettingsRefresh": true
}
```

Place it in an MDM profile or the system `managed-settings.json` even if the server also delivers it. Claude Code reads the server's value from its cache, whereas an endpoint value covers first launch. The endpoint value isn't ignored when server-managed settings exist, since any admin-controlled managed source can turn this key on. Allow `api.anthropic.com` on the network first.